**Q: Token expiry on a vault credential in Go: Unix seconds, an ISO string, or something else?**

It is a Go time value wrapped in `anthropic.Time(...)`. For an MCP OAuth credential in a Claude Managed Agents vault (beta), the field is `ExpiresAt`, and it is written the same way whether you create the credential or update it later:

```go
// Creating
create := &anthropic.BetaManagedAgentsMCPOAuthCreateParams{
    MCPServerURL: "https://mcp.slack.com/mcp",
    AccessToken:  "xoxp-...",
    ExpiresAt:    anthropic.Time(time.Date(2026, time.April, 15, 0, 0, 0, 0, time.UTC)),
    // Refresh: ...
}

// Updating
update := &anthropic.BetaManagedAgentsMCPOAuthUpdateParams{
    AccessToken: anthropic.String("xoxp-new-..."),
    ExpiresAt:   anthropic.Time(time.Date(2026, time.May, 15, 0, 0, 0, 0, time.UTC)),
    // Refresh: ...
}
```

`AccessToken` changes from a plain string to a wrapped one between the two structs, while `ExpiresAt` keeps the `anthropic.Time` form in both.